**`$.ui.resolve(e)` and element trees in Claude Code mods**

`$.ui.resolve(e)` gives a `ui.render` hook the elements that the app can draw, such as `Box`, `Text`, and `Button`. The hook, part of a Claude Code mod (a plugin with hook code), returns an element tree built from them, for instance a `Box` holding other boxes, text, and buttons. `Box` accepts props including `flexDirection` (`'row'` or `'column'`), `columnGap`, and `children`. `Text` accepts `children`. In JavaScript:

```javascript
const { Box, Text, Button } = $.ui.resolve(e)
return Box({
  flexDirection: 'column',
  children: [Text({ children: ['Count: ' + count] })],
})
```